# Deciding what a remote server's MCP Registry listing needs

Publishers describe an MCP server to the MCP Registry in `server.json`, where the `remotes` array lists the URLs of a hosted server. The Registry is in preview, and breaking changes or data resets may happen before general availability. Two questions settle which further properties the file should have.

**Does the endpoint expect particular HTTP headers?**

If it does, add `headers` to the `remotes` entry, which instructs MCP clients to send the headers you list. The value is an array, with one object per header. An endpoint that takes an API key can be written this way, using the fields `name`, `description`, `isRequired` and `isSecret`:

```json
{
  "type": "streamable-http",
  "url": "https://analytics.example.com/mcp",
  "headers": [
    {
      "name": "X-API-Key",
      "description": "API key for authentication",
      "isRequired": true,
      "isSecret": true
    }
  ]
}
```

An endpoint with no such need can be listed with just `type` and `url`. When the value that differs between users is part of the address, such as a tenant or region, URL template variables in `{curly_braces}` are the feature that fits.

**Is the server also distributed as a package?**

A hosted-only server needs `remotes` alone. It requires no `packages` entry, and package ownership verification does not apply to it.

When the same server also ships as a package, for example on npm, keep `remotes` and add `packages` to the same file. The two properties can coexist, and the listing then supports remote and non-remote installation. The reason to include both is to leave the decision to MCP host applications, each of which can choose the installation method it prefers.